**Porting to Claude Sonnet 5.5 from code that used thinking `"disabled"`. Can I keep relying on `drop_block` when we rewrite history?**

Not in that mode. On Claude Sonnet 5.5 the thinking type `"between_tools"` takes the place of `"disabled"`, and it does not accept `block_binding`: the Claude API returns a 400 if you send both. As a result `drop_block`, which discards `thinking` blocks invalidated by an edit to earlier messages, is unavailable there. Two options remain. Keep the history append-only, or strip the thinking blocks yourself from the edited turn onward. You can still see what failed: on a request that gets no error, sending the preserved-thinking beta header alone lists the failed blocks as `thinking_mismatch_allowed`.